A logistics company has four teams building parts of a shipment-tracking product in Python, TypeScript, C# and Go. The lead wants each team to get a first answer from Claude and wonders whether she must teach four different approaches.

One outline covers all four Anthropic SDKs, because the Claude API quickstart program follows the same steps in each language:

1. Create a client.
2. Send a single Messages API request with three inputs: the model `claude-opus-5-6`, a max tokens value of 1000, and a messages list that holds one user message.
3. Loop over the content blocks in the response (the pieces that make up the reply) and print only the text blocks.

The syntax is what differs. The request call is `client.messages.create` in Python and TypeScript, `client.Messages.Create` in C#, and `client.Messages.New` in Go.